**Lifecycle dates on Claude Models on Google Cloud (Google managed)**

Lifecycle dates, such as the date a model is retired, are set by Google for the models that Claude Models on Google Cloud (Google managed) serves. Those dates can differ from the schedule that applies on the Claude API. A model's current retirement date for this offering is published on Google Cloud's "Anthropic Claude models on Agent Platform" page. Anthropic's Model deprecations page explains what the terms Deprecated and Retired mean.